**Worked example: one alert, investigated with claude-tag-oncall**

Suppose an alert bot posts in a team's Slack monitoring channel, and an engineer replies in the thread with "@Claude is this alert real?". This runs `incident-investigate`, a skill of the claude-tag-oncall plugin. Assume that a workspace admin has given Claude agent connectors (credentials that Claude holds itself) for GitHub, Sentry, PagerDuty and LaunchDarkly.

The bot's post is data already in hand, as any pastes would be. The plugin treats that material and connector access as two important signals, so it has Claude read the post while pulling live data through the connectors, not one only after the other.

Each connector answers a different question:

- **Has this happened before?** PagerDuty, like Opsgenie or incident.io, shows whether the alert is a repeat and how past occurrences resolved. It also identifies who is oncall and the exact shift window.
- **What is failing?** Sentry lists new issues first seen in the window and the top regressions per service. Its stack traces make it possible to follow one failing request.
- **What changed?** GitHub, or GitLab for a team that uses it, supplies the recent merges and deploys that answer "what changed just before onset".
- **Did a flag move?** LaunchDarkly or a similar tool shows flag flips near onset. When one lines up, it points to the fastest-to-undo mitigation.

If the fix turns out to be code, the code host connection allows the fix to be linked to the actual change and a draft PR to be opened. Later, at the rotation handoff, the paging connection contributes page counts and ack/resolve times.